With a patient due shortly, an internist wants a quick account of what happened at the most recent appointments, plus a way to check each statement. In Elation Health's electronic health record (EHR), the Clinical Insights feature handles this. Before the visit he can click a customizable button such as "Summarize last three visits" or "search for a condition." Claude Haiku 4.5, which exclusively powers the feature, then synthesizes the most relevant information: recent assessments, treatment changes, lab trends, vitals and follow-ups. The result is a concise summary with citations back to the underlying notes, labs and problem list entries. If a line about a lab trend surprises him, the citation identifies the chart entry behind it. Anthropic's customer story on Elation describes this workflow.